**Decision guide: does Desert Rose suit a project?**

Desert Rose is a theme in theme-factory, one of the skills in Anthropic's anthropics/skills repository on GitHub. Skills are folders of instructions and resources that Claude loads for specialized tasks. The theme's definition lives in `skills/theme-factory/themes/desert-rose.md`, and three questions drawn from that file help decide whether it fits.

*Is the subject one the theme names?* Under the heading "Best Used For", the file lists five kinds of work:

1. Fashion presentations
2. Beauty brands
3. Wedding planning
4. Interior design
5. Boutique businesses

A deck for a wedding planner, a beauty brand or a boutique falls directly within that list. A project outside these five areas is not among the uses that the file recommends.

*Is the intended tone soft and elegant?* The theme describes itself as soft and sophisticated, with dusty, muted tones, and it presents that character as right for elegant presentations. If the project calls for that mood, the description matches.

*Do the lead colors work for the material?* The primary color is Dusty Rose, hex code `#d4a5a5`, which the file labels "Soft primary color". The accent is Clay, hex code `#b87d6d`, labeled "Earthy accent". A brand or event that is comfortable with Dusty Rose leading and Clay accenting agrees with the roles the theme assigns.

When the answer to all three questions is yes, the project matches Desert Rose on subject, tone and lead colors.